A lab technician has the MCP Inspector listening on all interfaces of a test machine, with `DANGEROUSLY_BIND_ALL_INTERFACES=true` set. Browsing from the machine itself at `localhost` works perfectly. When a colleague uses the machine's network address, the Inspector doesn't accept her browser's origin.

This is how a wildcard bind behaves in the MCP Inspector, the tool for testing Model Context Protocol servers. A wildcard bind, typical of containers, listens on every interface. Loopback access works out of the box, but reaching the Inspector at a non-loopback address requires `ALLOWED_ORIGINS`, the list of accepted browser origins:

```
ALLOWED_ORIGINS=http://localhost:6274,http://127.0.0.1:6274,http://192.168.1.50:6274
```

The technician includes the two loopback forms because the variable replaces the default list instead of adding to it. He also keeps authentication on, since someone else can now reach the instance.